A customer who is being walked through a form by a support agent over Zoom Cobrowse may refresh the page partway through the assistance. Among the common challenges covered by the Zoom plugin's Form Completion Assistant use case, in the anthropics/knowledge-work-plugins repository, this one has a short stated solution: the developer should implement auto-reconnection, with details in the linked Auto-Reconnection Guide.